Seven Zoom endpoints share a strict pattern in the Zoom plugin's granular OAuth scopes reference (repository anthropics/knowledge-work-plugins): only an `:admin` scope is listed, with neither an unsuffixed nor a `:master` form. Assigning a division is `division:write:member:admin` and listing members is `division:read:member:admin`. The others are `division:write:division:admin` (create), `division:read:division:admin` (get), `division:read:list_divisions:admin` (list), `division:update:division:admin` (update) and `division:delete:division:admin` (delete). These seven form the Divisions table under the Zoom User product.